An invoice-categorizing tool built on Claude has five trial test cases scored, and its developer has been pasting the results into chat for the finance lead to skim.

The `/claude-api build-eval` workflow, which builds an eval (inputs, a runner and a grader) for a Claude app, has a set layout for such pilot cases. They are written to a baseline directory as result rows plus trace files, where `<flow>` names the app flow under test and `<id>` the case:

```
.claude/hillclimb/<flow>/baseline/
    results.jsonl
    traces/<id>_rep0.json
```

The workflow's report builder then runs on the flow directory and produces `report.html`. That file, not a chat summary, is how the finance lead reviews the pilot. The pilot uses the same shape as the full eval run's output, for which this layout is the default when starting fresh.